Two audiences appear when AKS pods authenticate to the Claude API through Microsoft Entra, and they are unrelated. The Anthropic federation rule looks at the `aud` claim of the Entra-issued v2.0 token, which holds the client ID of the app registration representing the Claude API. The federated credential on the managed identity concerns an earlier token, the Kubernetes service account token that the pod redeems at Entra. For that incoming token Entra expects one fixed audience, `api://AzureADTokenExchange`.